**I planned to authenticate to our telemetry collector with `otlpHeadersHelper`. Where do I set that in Claude for Government?**

You can't set it there. Claude for Government delivers neither `otlpHeadersHelper` nor `otlpAuthMode`. Put the credential in **Telemetry headers** on the admin portal's **Config** page instead, for example as an Authorization header that carries your OpenTelemetry collector's token. The setting covers all products, has no headers by default, and each product sends what you enter with every telemetry request.

Pick the credential carefully. Each member's app receives these headers and sends its telemetry straight to the collector, so use a credential whose only ability is sending data to that collector.